pypdf, reportlab and pypdfium2 all have BSD in their entries in the license list that closes the PDF skill's REFERENCE.md, a file in the research-agent demo of anthropics/claude-agent-sdk-demos. For pypdf and reportlab the entry reads "BSD License". The entry for pypdfium2, a Python binding for Chromium's PDF library PDFium, differs from those two and reads "Apache/BSD License".